**Postmortem: a Go service that lost the start of a Claude Managed Agents reply**

*What happened.* A small Go service asked an agent to list the open TODO comments in a repository. It used the Anthropic Go SDK (`github.com/anthropics/anthropic-sdk-go/v2`), where Managed Agents lives under `client.Beta`. The service sent the request first and attached to the session's events afterwards, and the early part of the activity was missing from its log.

*Cause.* A session's events are delivered over server-sent events (SSE), and the stream carries only events that occur after it opens. Anything that happened between the send and the opening of the stream was not delivered on it.

*Fix.* The two calls were swapped, so that `StreamEvents` runs before `Send`. Here `session` is an existing session and `ctx` is a `context.Context`.

```go
stream := client.Beta.Sessions.Events.StreamEvents(ctx, session.ID, anthropic.BetaSessionEventStreamParams{})
defer stream.Close()

if _, err := client.Beta.Sessions.Events.Send(ctx, session.ID, anthropic.BetaSessionEventSendParams{
    Events: []anthropic.BetaManagedAgentsEventParamsUnion{{
        OfUserMessage: &anthropic.BetaManagedAgentsUserMessageEventParams{
            Content: []anthropic.BetaManagedAgentsUserMessageEventParamsContentUnion{{
                OfText: &anthropic.BetaManagedAgentsTextBlockParam{
                    Text: "List the open TODO comments",
                },
            }},
        },
    }},
}); err != nil {
    panic(err)
}

for stream.Next() {
    current := stream.Current()
    fmt.Println(current.ID) // event handling and exit conditions go here
}
if err := stream.Err(); err != nil {
    panic(err)
}
```

*Second finding.* The original code never called `stream.Err()`. The corrected version advances with `stream.Next()`, reads each event with `stream.Current()`, and checks `stream.Err()` once the loop has ended. Every value read this way has the type `anthropic.BetaManagedAgentsStreamSessionEventsUnion`.

*Follow-up.* The team also added the `defer stream.Close()` line directly after the call that opens the stream, so the stream is closed when the surrounding function returns.